**Four Companies Running Claude Code Auto Mode: A Comparison**

Auto mode is a Claude Code permission mode that replaces approval prompts with a classifier. Each tool call passes through the classifier, which is targeted at blocking actions that are irreversible, destructive, or aimed outside the user's environment. Anthropic's August 7, 2026 article on auto mode named four companies already running it as their production default.

| Company | Where it ran | What Anthropic reported |
|---|---|---|
| Adobe | Merchandising platform team | An agentic loop builds and verifies pricing and promotional pages, and engineers receive finished pull requests (PRs) for review |
| Nuro | Research and engineering orgs | Overnight research agents hill-climb evaluation metrics and return finished PRs for review by morning |
| Gusto | Adopted with engineers' permission fatigue in mind | About 10% of sessions since mid-May included a classifier denial |
| Garner Health | All 550 employees | Pushed as the default via managed settings |

Adobe and Nuro share an output, the finished PR awaiting review, but their work differs. Adobe's team is responsible for keeping pages on Adobe.com accurate and current across 90+ countries and 30+ languages, whereas Nuro's agents do research overnight.

Gusto and Garner Health are described in terms of how permissions were handled. At Gusto, permission fatigue was pushing engineers toward bypassing permission checks entirely, and the company adopted auto mode to end it. Anthropic presented the denial figure as evidence that the classifier does real work without slowing legitimate tasks. Garner Health's rollout standardized a company-wide software development lifecycle (SDLC) that no longer depends on hand-curated command allowlists.